Neither Anthropic's approval of a customer nor the Platform Zero Data Retention terms is the origin of zero data retention (ZDR) when a Claude Platform vendor's customers apply to Anthropic for it. Approval selects which customers may use ZDR on Covered Models, and the terms stretch ZDR to the Covered Models within their scope. ZDR itself comes from the vendor's Legacy ZDR arrangement. The organization that serves those customers needs one, and the account team is the place to turn if it's missing.